**Q: I believe Zoom RTMS can give me still-image formats as well as H.264, for both video and shared screens. Is that right?**

That's right. Zoom Realtime Media Streams (RTMS) delivers video as H.264, JPG, or PNG, and screen share comes in those same three formats. The `zoom-rtms` skill in the partner-built Zoom plugin for Claude lists different use cases for the two streams, however. Video is suited to recording, AI vision, thumbnails, and active participant selection. Screen share is suited to content capture and slide extraction, so an app that pulls slides out of a live presentation would work with the screen share stream.